One price list, two stored files: that was the gap in a yacht charter company's tidy-up script. A booking agent had attached last year's rates to a message in a claude.ai project, and the developer's script counted that as a single item to remove.

In the new projects experience, a project holds its own copy of any file that a user attaches to a message. The Compliance API, available to Claude Enterprise organizations with the `delete:compliance_user_data` scope, can remove that copy through Delete file, given the file's current ID. Doing so can leave the file that the agent uploaded. Removing the entire project with Delete project can leave the upload too.

The script should track the project's copy and the user's upload as separate things. After a successful delete, it reports that the project's copy is gone and makes no claim about the upload.